# Worked example: debugging a stdio server that crashes, in the MCP Inspector web client

A developer has a local Model Context Protocol (MCP) server that exits during one tool call. She starts the Inspector's web client with it:

```bash
npx @modelcontextprotocol/inspector node build/index.js
```

The server reports the `tools` and `logging` capabilities, so **Tools** and **Logs** appear. It reports neither `prompts` nor `resources`, so the **Prompts** and **Resources** tabs are absent. Because the transport is stdio, she gets **Console**, which shows the process's `stderr`. **Network**, the raw HTTP view, is only for HTTP / SSE servers and never shares the screen with Console.

To watch output while calling the tool, she pins the monitor group (Tasks, Logs, Protocol, Network and Console). Its tabs move out of the tab bar into a right-hand sidebar, which she drags wider within its range of 480 to 720 pixels. On a narrower window the maximum shrinks so that the main area keeps at least 768 pixels. She selects Console, fills in the arguments in Tools and makes the call.

The process exits. In **Active Sessions**, the list of connections that the backend holds, the row reads **Closed**, meaning that its transport has died. An older row reads **Detached**: no tab is attached, and its events queue until a tab reattaches or the backend closes it.

She clicks **Terminate** on both. Terminate closes a session's connection, ends its stdio process and removes the row, and any tab still attached is told that the connection was terminated. The refresh button re-reads the list, and **New tab** opens another Inspector tab with a session of its own.